**What JSON payload does the credential archive call need?**

*I keep hunting for the JSON to send when archiving a vault credential on the Claude API. Something like an "archived" flag? I can't work out what belongs in it.*

You don't need to build a payload. Anthropic's example requests to the beta Archive a Credential endpoint send no request body. The vault and the credential are both named in the path:

```
POST /v1/vaults/{vault_id}/credentials/{credential_id}/archive
```

Two of the three curl examples, the one for `api.anthropic.com` and the one for Google Cloud (Anthropic managed), add this header to the empty request:

```bash
-H 'Content-Length: 0'
```

The example for Claude Platform on AWS also has no body, but it leaves the `Content-Length` header out.